**`vertex.WithGoogleAuth` vs `vertex.WithCredentials`: how do the signatures differ?**

By one argument. Both functions come from the Anthropic Go SDK's `vertex` package, which covers Claude Models on Google Cloud (Google managed), and both begin with a context, a region and a project ID, in that order. `WithCredentials` adds a fourth parameter for the credentials you supply.

```go
import "github.com/anthropics/anthropic-sdk-go/v2/vertex"

// Three arguments
vertex.WithGoogleAuth(ctx, region, projectID)

// Four arguments
vertex.WithCredentials(ctx, region, projectID, creds)
```

Choose `WithCredentials` when your program has a `creds` value to pass in; `WithGoogleAuth` takes no such argument. The Anthropic-managed offering on Google Cloud uses a separate package, `googlecloud`, whose client is in beta.